A workspace request to the Admin API can report that only part of its changes may have been saved. With Enterprise Frontier Safeguards customer-owned storage, a Claude Platform beta, the recovery is to resend the identical request, which doesn't redo whatever was already stored. Check the response's message beforehand, because it may ask for one preparatory change: setting to `none` the field called `safeguards_storage`, spelled `SafeguardsStorage` in C# and Go and `safeguardsStorage` in Java and PHP.